**My understanding is that a deployment budget works like a prepaid pot that all the runs draw down. Correct?**

No. On a Claude Managed Agents scheduled deployment (beta), the optional `budget` object (`Budget` in C# and Go) limits each run separately. Whenever the deployment starts a session, it copies the cap onto that session. Nothing accumulates across runs.

Amounts are in cents, so `"2000"` means about $20 USD, and every run can spend up to roughly that much. Ten runs could therefore total around $200.

Each of these sessions acts like any other budgeted session: it pauses with `budget_reached` when its own list cost reaches the cap. Spending by earlier runs doesn't count toward it.